The `repo` scope is what a GitHub token needs for a Claude Managed Agents (beta) session to clone private repositories or create pull requests. Issues are more flexible: reading or creating them takes `repo` for private repositories, or `public_repo`. Prefer fine-grained personal access tokens limited to the minimum required permissions, and do not supply a token that has broad access to your GitHub account.

| Action | Required scopes |
| --- | --- |
| Clone private repos | `repo` |
| Create PRs | `repo` |
| Read issues | `repo` (private) or `public_repo` |
| Create issues | `repo` (private) or `public_repo` |